Amara teaches a workshop on AI tools. She demonstrates with Claude, but several attendees use other assistants and ask whether learning to hook up an internet-hosted data source will be wasted on them.

It carries over. Remote MCP (Model Context Protocol) servers, which offer tools, prompts and resources over the internet, are supported by many clients, and Claude is one of them. Claude's way of connecting is called Custom Connectors: the user adds one in the "Connectors" settings, enters the server's URL and completes any authentication. Custom Connectors are Claude's implementation, but the underlying concepts apply broadly to other MCP-compatible clients. Amara can therefore demonstrate in Claude and tell attendees that the concepts transfer, provided their own application is MCP-compatible.